**Where does an `org:admin` token come from?**

*New to all this. I'm trying to read a service account with the Claude API, and apparently I need an OAuth token with something called `org:admin`. How do I actually get one?*

There are two sources for an OAuth access token with the `org:admin` scope. The first is this login command:

```bash
ant auth login --scope org:admin
```

The second is a workload identity federation (WIF) rule. A token from either route satisfies the Claude API's Get Service Account endpoint, `GET /v1/organizations/service_accounts/{service_account_id}`, which retrieves a service account by its ID. An Admin API key is not a third option, because this endpoint doesn't accept those keys.